**Which Claude SDKs tidy up a fallback turn most thoroughly?**

*I want to write as little history filtering as possible.*

C#, Go, and Java do the most. Their client-side refusal fallback middleware (beta) is `BetaRefusalFallbackHandler` in C#, `betafallback.BetaRefusalFallbackMiddleware()` in Go, and `BetaRefusalFallbackInterceptor` in Java. When a history turn contains a `fallback` block, the marker for a handover between models, these three SDKs remove the following from the part of the turn before the last `fallback` block:

- thinking blocks
- `connector_text`
- every `tool_use`
- each `server_tool_use` that has no result

The two tool rules differ: `tool_use` blocks go whether or not they were answered, while a `server_tool_use` goes only when its result is missing. The `fallback` blocks themselves are also removed before the request is sent.